Newly responsible for a live document-review agent, Tomás asks what he is supposed to watch now that launch is over.

Anthropic's forward deployed engineering (FDE) agent playbook gives owners of a live agent two key responsibilities: measuring the agent, and keeping the agent and the SOP (standard operating procedure) in step.

Measuring has several parts. Tomás should run sampled QA on live output. He should run regression evals, which check that performance has not slipped, on every change, including model upgrades. Alerts should be set on drift and on cost per case. When reviewers find a case the agent got wrong, he adds it to the golden dataset, the set of real cases with the inputs the agent sees and the outputs the work should produce. The next change is then tested against that case.